Marisol runs a two-person landscaping design business. Most of her week goes to site visits, and the paperwork piles up behind her: a proposal for one client, a quote for another, a contract that somebody still has to sign. She already works with Claude and wants to handle these documents from the same place.

The PandaDoc plugin in the Claude marketplace addresses this. According to its listing, it lets users create proposals, quotes, contracts and NDAs (non-disclosure agreements), send them for e-signature, which PandaDoc calls eSign, and track who has signed, all from their AI assistant. For Marisol, that covers drafting the document, getting it to the client and seeing whether the signature came back.

The listing is at claude.com/marketplace/plugins/pandadoc, and it has an "Add to Claude" button.